**IAM actions for telemetry destinations on Claude Platform on AWS**

*Setting up telemetry export. What do I need to create, edit and test a destination?*

On Claude Platform on AWS, these routes start with `/v1/organizations/telemetry_destinations`, and the actions use the `aws-external-anthropic` prefix:

| Method and path suffix | IAM action |
| --- | --- |
| `POST` | `CreateAccountTelemetryDestination` |
| `GET` | `ListAccountTelemetryDestinations` |
| `GET /{id}` | `GetAccountTelemetryDestination` |
| `POST /{id}` | `UpdateAccountTelemetryDestination` |
| `DELETE /{id}` | `DeleteAccountTelemetryDestination` |
| `POST /{id}/test` | `TestAccountTelemetryDestination` |

Your tasks need the create, update and test actions. All six are account-scoped, so use `Resource: "*"`; a workspace ARN has no effect. A destination can export telemetry from every workspace and region in the organization, so grant create and update only to principals trusted with all of it. CloudTrail classifies these actions as Management (control-plane) events.